The outcome of **Revoke** determines the next move for a leaked setup or connect token on a Claude Enterprise MCP tunnel. If the Owner's revoke fails twice, the team switches to the response for a compromised MCP tunnel. In any other case it goes on to check the tunnel's certificates and tokens, and it doesn't wait for a connect token's open connections to end first.